Posting to Facebook, Instagram, Threads, X and LinkedIn, as well as to Pinterest, Bluesky, Telegram, YouTube and TikTok, is covered by a single plugin listed in the Claude marketplace. A user's own posts can be published or scheduled to their own connected accounts on any of these ten platforms. The plugin that does this is Hermoso Social Scheduler.